**I spotted a typo in one of the Claude Cookbooks guides, and I also have an idea for a new example. I assume small fixes like mine are welcome too, not just big new guides?**

You assume correctly. The Claude Cookbooks, kept in the anthropics/claude-cookbooks GitHub repository, welcome contributions from the developer community of several kinds: submitting an idea, fixing a typo, adding a new guide or improving an existing one. Before you contribute, review the existing issues and pull requests so that you don't duplicate work someone else has already started. Your idea for a new example or guide belongs on the repository's issues page, which is where such suggestions are meant to be shared.